Comparing the drugs in one class on mechanism, approval status, safety profile, drug-drug interactions and the categorized reasons their trials were stopped gives a class-wide view of safety. DrugBank's listing in the Claude marketplace calls this benchmarking safety across a drug class. Claude users can run such comparisons through the DrugBank plugin, which connects to Biopharma OS.